**`.claude/skills` in a repository mounted in Claude Managed Agents**

`.claude/skills` at the root of a GitHub repository is picked up automatically when that repository is mounted in a Claude Managed Agents session. Discovery happens at session start, and the skills are injected into the agent. When a request matches a skill's description, the agent uses a read-then-follow protocol: it reads the skill and then follows it. The July 2026 Claude Cookbook recipe "Skills: pick up a repo's .claude/skills automatically" shows this and also covers the layout and lifecycle rules.